Escape-room designers use a puzzle checker that should reveal how Claude worked through their clues, so they can spot unfair leaps. The app asks Claude Opus 5.6 for adaptive thinking, yet the saved reasoning is an empty string every time.

On the Claude API, a readable summary of the thinking has to be requested. The `display` field inside `thinking` defaults to omitted on Fable 5/5.1/5.2, Mythos 5/5.1/5.2, Opus 4.7+ and Sonnet 5+, which leaves the thinking text empty. Opting in takes one field:

```typescript
thinking: { type: "adaptive", display: "summarized" },
```

Timing affects the interface as well. Claude Opus 5.6 and Claude Sonnet 5.6 deliver a summary only when its thinking block finishes, so the checker should show a placeholder while a block is open and expect the text once that block ends.